**My org plugin ships its own server program. How do I point .mcp.json at it without hardcoding the install path, and can I read a value the user configured?**

For a local MCP server in a plugin under Claude Desktop on 3P's system-wide `org-plugins/` directory, set `command`, with optional `args` and `env`. The command is either a program name on `PATH` or an absolute path, and `${CLAUDE_PLUGIN_ROOT}` stands for the plugin's directory under `org-plugins/`:

```json
{
  "mcpServers": {
    "internal-search": { "command": "${CLAUDE_PLUGIN_ROOT}/search-server" }
  }
}
```

User-configured values won't work here. Claude Desktop skips any local entry that references `${user_config.<key>}`.